The operations lead at a logistics company watches staff start dozens of short Cowork tasks a day through the company's gateway. He asks whether the instructions common to all those tasks can be reused from one task to the next.

Prompt caching in Cowork does this. Claude Desktop v18.19841.1 (2026-12-01) improved it for third-party (3P) deployments with Bedrock, Vertex AI, Foundry and gateways. The instructions that every task shares are cached apart from each task's own instructions, so a new task can reuse them.

His gateway setup is among the covered cases, and the improvement arrived with that release. His step is to get the team's computers updated to v18.19841.1.